`aws/aws-sdk-php` and `aws-sdk-core` are AWS packages installed next to the Anthropic SDK when PHP and Ruby projects use the beta client for Claude Platform on AWS. TypeScript, C# and Go each need a single install command. Rust needs two, one enabling the `aws` feature of the `anthropic` crate and one adding `tokio`.

```bash
# PHP
composer require anthropic-ai/sdk aws/aws-sdk-php
# Ruby
gem install anthropic aws-sdk-core
# TypeScript
npm install @anthropic-ai/aws-sdk
# C#
dotnet add package Anthropic.Aws
# Go
go get github.com/anthropics/anthropic-sdk-go/v2/aws
# Rust
cargo add anthropic --features aws
cargo add tokio --features macros,rt-multi-thread
```